**Q: Does a cap on the advisor count its thinking, or only the visible advice? And what does the config look like?**

It counts both. In the Messages API, `max_tokens` on the definition of the advisor tool (beta) limits the advisor model's total output, thinking plus text, for each call. In Python:

```python
tools = [
    {
        "type": "advisor_20260301",
        "name": "advisor",
        "model": "claude-opus-5-6",
        "max_tokens": 2048,
    }
]
```

Each consult gets the cap independently. If the executor model calls Claude Opus 5.6 three times within one request, every one of those calls may produce up to 2048 tokens; the allowance is not shared among them. This option belongs to the Messages API. Managed Agents, where you set `advisor` in the agent's `multiagent` block, has no `max_tokens` option for the advisor.